How long can a model manage a back-end system unattended? Nate Schmidt of Cursor planned, as of July 2026, to find out through runs lasting days to weeks. His colleagues were meanwhile finding performance bottlenecks and user pain points before anyone reported them, and constructing eval environments that were more sophisticated and closer to reality. According to Anthropic's customer story on Cursor, the model behind both that ongoing work and the planned experiment was Claude Fable 5.